Turning off an organization's Compliance API stops activity recording, and there is no way to recover the events that are missed. In the Anthropic Terraform provider, the switch with this effect belongs to the `anthropic_compliance_settings` resource. That resource requires a single argument, of type Attributes, which sets the Compliance API on or off and is called `state`.